`date` is an optional query parameter of the Claude API's beta Get Connector Usage endpoint, `GET /v1/organizations/analytics/connectors`. It takes a UTC date in YYYY-MM-DD format and picks the day to report connector usage for. The value can be no earlier than 2026-01-01. A request uses either `date` or `starting_date` (which begins a date range), not both. Calls need a Claude Enterprise plan and a key scoped `read:analytics`.

```
GET /v1/organizations/analytics/connectors?date=2026-02-10
```